The `ant` CLI and the Python, TypeScript, and Go SDKs each include a self-hosted worker for the self-hosted sandboxes (beta) of Claude Managed Agents. None of these four works with Claude Models on Google Cloud (Anthropic managed). In their place, you implement a custom worker that makes direct calls to the Environments Work endpoints. That worker also needs the Google Cloud IAM roles and permissions that cover environments.